**Decision guide: which Draup for Sales data to ask for before a displacement play**

A displacement play is an effort to replace a vendor that a customer already uses, and that existing vendor is called the incumbent. Draup's listing for Draup for Sales, a Claude marketplace plugin for B2B sellers, counts mapping incumbents before such a play among its typical uses. The others are preparing for a meeting in minutes, finding the right decision makers, spotting why-now triggers and prioritizing a territory. Several categories of data touch on incumbents, and the right one depends on the question.

**When the question is which incumbents are connected to the account's main goals,** ask for strategic priorities. Draup for Sales reports board-level priorities and ties incumbents and technology to each one.

**When the question is which products are in place,** ask for technology data. It shows the products that the account uses.

**When timing matters,** ask for technology adoptions. These are dated, so they indicate when an adoption took place.

**When the incumbent is a service provider,** ask for outsourcing and deals. This category names the providers that the account works with and the workloads that each one handles.

Among the tools in the listing, two refer to deals by name: `customers_deals_v3` and `deals_get_data_count`. They sit outside the plugin's `accounts_` and `ecosystem_` tool families, as do the two filter-building tools, `build_company_filters_v3` and `build_news_filters_v3`.